**Predict the behavior: two calls, one Anthropic Python SDK client**

Read this Python program, which sends two requests to the Claude API, and answer the questions before looking at the solutions.

```python
import anthropic

client = anthropic.Anthropic()

client.with_options(timeout=5.0, max_retries=5).messages.create(
    model="claude-opus-5-6",
    max_tokens=1024,
    messages=[{"role": "user", "content": "Hello"}],
)

client.messages.create(
    model="claude-opus-5-6",
    max_tokens=1024,
    messages=[{"role": "user", "content": "Hello"}],
)
```

1. Which timeout and retry limit apply to the first request?
2. Which apply to the second?
3. The server answers the first request with status 429. What does the SDK do?
4. Which exception signals that a request ran out of time?

**Solutions**

1. The first request has a 5-second timeout and may be retried up to 5 times, because `with_options()` overrides both settings for that call.
2. The second request falls back to the SDK defaults: a 10-minute timeout and 2 retries. `with_options()` does not mutate `client`, so nothing carries over. A change meant for every call belongs on the constructor, as in `anthropic.Anthropic(timeout=20.0)`, and `max_retries` can be set there as well.
3. It retries automatically with exponential backoff. Status 429 is on the retry list together with 408, 409, any status of 500 or above, and connection errors. Setting `max_retries=0` would switch that behavior off.
4. The SDK raises `anthropic.APITimeoutError`. Timeouts are retried too, within the limit that `max_retries` sets.